**How to check a brief from `/law-student:case-brief` before it enters your outline**

The case-brief skill in the law-student plugin of anthropics/claude-for-legal marks its own uncertainty, and these steps follow those marks. The skill's stated concern is that a wrong holding, rule or line of reasoning makes an outline "a false map". It would rather say "I'm not sure — read it yourself" than invent, since it rates a brief built on a guess as worse than having none.

**Recall what you gave it.** Pasted case text lets the skill extract holding, rule and reasoning confidently. A bare case name means it worked from knowledge, which it says is worth a lot less, and it strongly recommends confirming such material against the actual case first. If Claude says it does not know the case well enough, go to the opinion.

**Resolve each `[UNCERTAIN: specific reason]` tag.** In the name-only situation, Claude is told to put this flag on every line it is unsure about.

**Look for `[VERIFY: check your casebook and professor's framing]`.** This tag accompanies cases with famous but contested interpretations, where Claude gives the majority reading. Compare it with your casebook and your professor's framing.

**Run the citation check.** The skill's default template ends by noting that the cite, quoted language and supporting authority came from an AI model and are unverified, and that AI-generated citations are sometimes fabricated or misquoted. Look each one up on Westlaw, CourtListener or your school's research tool before you use it in a brief, memo, outline entry or exam answer.